**Q: At Rakuten, is the limit on building agents still how many people can program?**

Not according to Yusuke Kaji, Rakuten's General Manager of AI for Business. For Kaji and his team, the constraint on building agents used to be who could write code, and by Anthropic's July 2026 article it had become who understands the business problem. Kaji said, "The modern corporation is designed to minimize the cost of communication," and he argued that agents like Claude Code can help minimize the cost of new innovation as well, such as a quick transition from idea to production. In his view, giving a capable person agents that hold context and taste lets hidden talent scale their potential "100 times more."